**`ANTHROPIC_CUSTOM_HEADERS` on Google Cloud**

`ANTHROPIC_CUSTOM_HEADERS` is the environment variable through which the latest version of the `ant` CLI adds custom HTTP headers to its API requests. It has a platform exception. On Claude Models on Google Cloud (Anthropic managed), the CLI ignores the variable, so custom headers are not available there, whatever `Name: value` lines it contains.